**Code review: adding SMTP settings to Helm values for self-hosted Claude Managed Agents**

A pull request adds email for risk detection alerts to a Kubernetes deployment of self-hosted Claude Managed Agents. The values file already has a `server` block near the top, and the author appended this at the bottom:

```yaml
server:
  config:
    mail:
      host: smtp.example.com
      from: cma-server@example.com
      recipients:
        - alerts@example.com
      username: mailer
    console:
      url: https://cma.example.com
```

**Comment 1, blocking.** The settings themselves are right, but this creates a second `server` block. When two blocks share a name, Helm keeps the last one only and reports no error, so everything in the original block would be dropped silently. Move these lines under `config` in the `server` block that already exists.

**Comment 2, blocking.** While merging, check whether the existing settings already contain a `console` section. If so, add `url` to that section and delete the new one. A self-hosted Claude Managed Agents server refuses to start when its settings file holds two `console` sections.

**Comment 3.** `username: mailer` needs a matching password. It's correct that none appears in this file, because the password is supplied as `CMA_MAIL__PASSWORD` in the server's environment. Please confirm that someone will set it before the restart. If our SMTP server accepts mail with no sign-in, drop the `username` line and set no password at all.

**Comment 4, for awareness.** Before more addresses are added under `recipients`, tell the team that the list isn't split by alert. All of those addresses receive every email, and each recipient sees who else is on it.